**My upload worked and I have a `$file` object in PHP. How do I get Claude to actually read it?**

Reference the file by ID in a `document` content block of a user message. With the Anthropic PHP SDK (0.43.0 or later, where the Files API needs no beta header), the block's `source` has type `file` and carries the ID under the key `fileID`. Put your instruction in a `text` block beside it:

```php
$message = $client->messages->create(
    model: 'claude-opus-5-6',
    maxTokens: 1024,
    messages: [['role' => 'user', 'content' => [
        ['type' => 'document', 'source' => ['type' => 'file', 'fileID' => $file->id]],
        ['type' => 'text', 'text' => 'Summarize this document.'],
    ]]],
);
```

Here `$file` is the object returned by `$client->files->upload()`. Spell the PHP key exactly as `fileID`, with both letters of `ID` in capitals.